**Q: Where is the Daily brief agent's procedure written down, and what is it told to do before it looks at Slack or GitHub?**

The run steps for the Daily brief quickstart, a Claude Managed Agents project in anthropics/claude-quickstarts, form the body of `agents/daily-brief/agent.md`. That file tells the agent to start by reading `preferences.md` fresh, and to stop if the preferences say stop. Next it is told to read its state, which has four parts. `bookmarks.json` records where each source was last read, and `ledger.md` records what was already reported. The other two are `notes.md` and the last run record. Reading the sources comes only after these two steps.